**Reading the answer to an MCP sampling request**

A Model Context Protocol (MCP) server that requested an LLM completion through the client can learn four things from the answer. The name of the generating model is in `model`. The reason generation ended, when known, is in `stopReason`. The message's speaker is in `role`. The generated data is in `content`, which takes two shapes: one block for something like a single text reply, or an array of one or more blocks for several tool uses or mixed content. These are the result fields of sampling, which protocol version `2026-07-28` deprecates.